Picking a model for a job that runs Bash or edits files in a sandbox leaves many choices on the Claude API. Two Haiku models qualify (`claude-haiku-4-5-20251001`, `claude-haiku-5-5`), four Sonnet models (`claude-sonnet-4-6`, `claude-sonnet-5`, `claude-sonnet-5-5`, `claude-sonnet-5-6`) and seven Opus models (`claude-opus-4-5-20251101`, `claude-opus-4-6`, `claude-opus-4-7`, `claude-opus-4-8`, `claude-opus-5`, `claude-opus-5-5`, `claude-opus-5-6`). Each supports the code execution tool and accepts all three current versions. Claude Haiku 4.5 gets only `code_execution_20250825` behavior from the newer two.